An office manager sends a precise request: these tab names, these column headers, and a commission formula written out in full. She has not mentioned how the text should look. Two requirements in Anthropic's xlsx skill, a folder of spreadsheet instructions for Claude in the anthropics/skills repository, settle both matters. On appearance, Claude is to use a professional font (Arial, Times New Roman) throughout, unless the user says otherwise. On content, Claude is to follow the user's spec literally, with the exact tab names, the exact column headers and the formula she spelled out. A neater commission calculation that produces a different result would not be acceptable. In the skill's words, "A redesign that computes something else fails, however elegant."